**Thinking handling: four things to audit**

Thinking handling covers whatever an application does to reasoning blocks before replaying them to the Claude API. For models with preserved thinking, including Claude Fable 5.1 and Claude Mythos 5.1, an audit looks for four behaviors:

1. Filtering out `thinking` or `redacted_thinking` blocks.
2. Reordering them.
3. Storing their text truncated or re-wrapped. A modified thinking block is its own 400.
4. Retrying a 400 by stripping the blocks without recording that this was done.